**My agent's tools only call our internal API and one package mirror. Where do I lock down network access for a self-hosted Claude Managed Agents sandbox?**

In your own VPC and firewall rules. With self-hosted sandboxes (beta), those rules determine what the sandbox can reach on the network. For your case, permit outbound traffic to the internal API and the package mirror, and block the rest. The general rule is to allow only the endpoints that your tools require. Skipping this leaves a real gap: if a tool execution is compromised and egress is unrestricted, it can reach arbitrary external hosts.